**Must I fetch our user directory before listing sessions in the Claude Compliance API?**

Only when you want to filter. Listing sessions across your whole Claude Enterprise organization has no prerequisite beyond a Compliance Access Key with the `read:compliance_user_data` scope. User IDs matter in one case: narrowing the remote session list (sessions in the cloud, at `/v1/compliance/apps/sessions/remote`) to specific people. For that, get the IDs from the List organization users endpoint first. The local session list (sessions on users' machines, at `/v1/compliance/apps/sessions/local`) has no user filter at all, so having the IDs won't let you narrow that request.